Code Review is the reviewing component of Anthropic's Claude Ship. It performs an in-depth review of pull requests against the codebase through multiple lenses. Its process has four steps: it collects findings, adversarially verifies them, categorizes them, and posts them to the pull request. For each repository, a team picks one of three review levels: Quick, Standard, or Deep.